Support leaders who want to see patterns in real time, and pass what they learn to other departments, need structure pulled out of raw ticket text. Claude provides it on one customer support automation platform by spotting trends, sorting similar issues into buckets, and bringing emerging problems to the surface. Anthropic's case study describes this business intelligence role as the third way Kodif puts Claude to work.